**Release managers in the Model Context Protocol project: selection**

Release managers in the Model Context Protocol (MCP) project come in two roles, primary and secondary, and both are filled from the project's Maintainers, the stewards of named areas such as an SDK or a tool. Maintainers may nominate themselves. Selection requires votes in favor from more than half of the Core Maintainers, the project-wide technical leadership. Lead Maintainers belong to that voting group, while emeritus members do not. Should a release manager become unavailable, Core Maintainers can pick a replacement through the same nomination and vote.